**For our org-wide Claude Code GitHub Action secret, can I just run `claude setup-token` and share my token with all the repos?**

Avoid that. The OAuth token from `claude setup-token` is bound to the Claude subscription of whoever generated it, which makes it a poor fit for a secret that many repositories share. For a shared secret, the Claude Code GitHub Action should use a Claude Console API key that continues to work after the person who created it leaves. A service account key scoped to a single Console workspace is one such key. Save it as the `ANTHROPIC_API_KEY` organization-level Actions secret so the repositories can use it without separate copies.